**The click goes to a different element than intended**

Sometimes a desktop agent built on Claude's computer use tool (screenshot, mouse and keyboard control) picks a completely different control from the one you meant. Look first at the wording of the task and at the screen: the instruction may allow more than one reading, or look-alike elements may sit close together. Splitting the task into smaller steps is one thing to try. The other is describing the target by appearance and location, known as a positional prompt, for example "the blue Submit button in the bottom-right".